A customer success manager finds two quiet names in his book of business. One person has shown no activity for five weeks, and the other for four months. He had planned to send both the same note. The Contact Signals Interpretation Guide in the Common Room plugin, a partner-built plugin in Anthropic's knowledge-work-plugins repository, separates these cases with two thresholds among its relationship signals.

No activity in 30+ days means the relationship is cooling, and a gentle check-in is appropriate. No activity in 90+ days means the contact is dormant and may need re-engagement from a different angle. The five-week contact has passed only the first threshold, so a light check-in fits. The four-month contact has passed the second, so the manager considers approaching from a new angle instead of reusing the same note.